"How will Anthropic check that Google really signed this?" asks an engineer whose genealogy app transcribes old parish letters on Compute Engine. She expects to do extra setup in Google Cloud so that her workload's tokens can be trusted by the Claude API.

No extra Google Cloud configuration is required. In Workload Identity Federation (WIF), the federation issuer is the record that registers Google as the source of identity tokens. Google publishes its OpenID Connect (OIDC) discovery document publicly, so the issuer's `jwks` setting uses discovery mode and Anthropic validates the tokens through standard OIDC discovery:

```json
{
  "name": "gcp",
  "issuer_url": "https://accounts.google.com",
  "jwks": { "type": "discovery" }
}
```

She can enter these values in the Claude Console's **Connect workload** wizard, under the **Google Cloud** tile, or send them to the Admin API. The `issuer_url` is the same value that appears in the token's `iss` claim.